Will the Claude API notice that the first part of a prompt is unchanged and reuse it, even though `cache_control` sits on a later, varying block? It will not. Content behind a breakpoint can be read from the prompt cache only if some previous request wrote an entry there, at a breakpoint of its own. Finding those previously written entries is all that the lookback in prompt caching does; it does not detect stable content by itself.